A public library's staff tool writes shelf blurbs for new arrivals with the Claude API. Librarians report that it "just fails," and the causes turn out to be mixed: a mistyped model name one week, a malformed request the next, and the branch Wi-Fi dropping after that.

Each of those causes has its own exception in the Anthropic Python SDK. An invalid model or endpoint raises `anthropic.NotFoundError`. A bad request raises `anthropic.BadRequestError`, and its `e.message` attribute holds the explanation. A network error, such as a lost internet connection, raises `anthropic.APIConnectionError`.

```python
import anthropic

client = anthropic.Anthropic()
try:
    response = client.messages.create(
        model="claude-opus-5-6",
        max_tokens=1024,
        messages=[{"role": "user", "content": "Write a shelf blurb for a sailing memoir."}],
    )
except anthropic.BadRequestError as e:
    print(f"Request rejected: {e.message}")
except anthropic.NotFoundError:
    print("Check the model name or endpoint")
except anthropic.APIConnectionError:
    print("Network error; check the internet connection")
```